`strict: true` and `output_config.format` are the structured outputs settings to strip from requests when an organization with customer-managed encryption keys (CMEK) migrates from Claude Opus 5.5 to Claude Fable 5.2. In such organizations, Claude Opus 5.5 supports structured outputs and Claude Fable 5.2 does not. With those settings gone, your own code has to validate the model's output.